# Worked Example: The Purchasing Side of the Arfiti Plugin

Suppose a bookkeeper uses the Arfiti plugin in Claude and has three jobs: a new supplier bill, a card charge with no ledger account yet, and a request for a view of what the company owes.

**The supplier bill.** This job fits the `arfiti-bill-processing` skill, which handles one incoming vendor bill end to end and works only through Arfiti's MCP (Model Context Protocol) tools. The skill reads the document and then finds the vendor or delegates that step. Accounts and tax codes are drawn from inputs that include the vendor's defaults and history.

**The card charge.** A card charge that the bank agent posts is one of the two kinds of purchase that `arfiti-account-choice` covers; the other is a line of a supplier bill. The account is chosen from the records, and the order of authority is fixed. A client rule ranks at the top, and the vendor default ranks next.

**The view of what is owed.** Running `/aged-payables` presents the server's AP (accounts payable) aging, formatted by `format_aging.py`. The output carries a certification, the vendors overdue by 1+ days, amounts coming due and credits, with days payables outstanding over the real period as an option. Its counterpart for customer balances, `/aged-receivables`, uses the same script, offers days sales outstanding as its option and includes labelled example follow-up.

For broader work the bookkeeper has `arfiti-erp`, which runs the Arfiti ERP through its MCP connector. That skill posts transactions and manages vendors, customers, employees, expenses, banking, payroll, fixed assets, budgets, projects, tax and period close.